**If I seed a session with three messages at creation, are they really saved in order by the time the call returns? And do they follow some special format?**

Yes to the first question and no to the second. When you pass `initial_events` while creating a Claude Managed Agents session, each event is validated and persisted before the create response comes back. They are handled in list order, and each one receives an ID assigned by the server. The result matches what you would get by posting those events to the send-events endpoint immediately after creating the session. The content rules for each event are also the ones that endpoint applies, so a `user.message` in `initial_events` is written the same way as one sent later.